**Turned on compaction for a long-running Claude API agent. Which usage numbers do I record per request now?**

Record the entries under `usage.iterations` and add them up. When a Claude API request runs a server-side step such as compaction, the tokens for that step are itemized in `usage.iterations`. To account for what the request consumed, sum the iterations instead of reading the top-level `usage` counts alone. If your logger was written before you enabled compaction and copies only the top-level numbers, update it to keep the iterations as well. The same handling applies to any request that runs such a server-side step, and it keeps your cost profile accurate when you later size levers like caching or effort from those logs.